When a creator asks what experience a piece of work produces, Claude Academy's AI Fluency for Creative Work course has a name for the answer: Creative Expression, or simply Expression. This kind of value sits in the Creative Value Lens, the course's tool for analyzing creative work, next to Human Connection and Distinctiveness. Learners rate it for real pieces of their own work.